A developer cleaning up test vaults in Claude Managed Agents (beta) may want them gone completely, with no record kept. A developer retiring a real user's credential may instead want to look back at it later. The second case requires an audit trail, and the right operation there is archive. The first case matches the operation that removes a vault or credential outright and retains no record of it, which is delete, a hard delete.